# Exercise: translate a Python snippet for TypeScript, C#, PHP, Go and Java on Amazon Bedrock

**Task.** A Python prototype for Claude Managed Agents (beta) on Amazon Bedrock touches `client.beta.agents`, `client.beta.sessions` and `client.beta.memory_stores`, which are the three resources that the SDK supports on Bedrock. It sets `model` and `execution_identity` on a new agent. Give the equivalent names in five other SDK languages.

**Preparation.** In each language, install the latest SDK or upgrade the existing one. The packages used for Claude in Amazon Bedrock (`bedrock-mantle`) include the Managed Agents client, but it is a different client, and `bedrock-mantle` model IDs don't work with it.

**Solution, resources.** TypeScript changes only the memory stores name, to `client.beta.memoryStores`. The other four languages look like this:

| Language | Agents | Memory stores |
| --- | --- | --- |
| C# | `client.Beta.Agents` | `client.Beta.MemoryStores` |
| PHP | `$client->beta->agents` | `$client->beta->memoryStores` |
| Go | `client.Beta.Bedrock.Agents` | `client.Beta.Bedrock.MemoryStores` |
| Java | `client.beta().bedrock().agents()` | `client.beta().bedrock().memoryStores()` |

Go and Java insert a Bedrock step in the path, and C# and PHP don't. Keep these names even when another Claude Managed Agents guide prints different ones.

**Solution, fields.** `model` holds a Claude model's inference profile ID and becomes `Model` in C# and Go. `execution_identity`, the required field naming an IAM role, becomes `ExecutionIdentity` in C# and Go and `executionIdentity` in Java and PHP.

**Checking the work.** The Bedrock resources have their own parameter types, which show each request's fields. For agent creation the type is `BedrockAgentCreateParams`, or `anthropic.BetaBedrockAgentNewParams` in Go.